Which key goes into the nightly job? Mei-Ling, an IT administrator at an architecture firm on Claude Enterprise, holds several credentials and wants a report of every place the firm's plugins are stored.

Her job calls List Plugin Marketplaces in the Claude API (`GET /v1/organizations/plugin_marketplaces`), which lists the organization's and members' personal plugin marketplaces. The key travels as a bearer token:

```bash
-H "Authorization: Bearer $ANTHROPIC_API_KEY"
```

Two kinds of credential are accepted in that header. One is an Admin API key that has the `read:plugins` or the `read:org_audit` scope. The other is a Compliance Access Key with the `read:compliance_org_data` scope, which is accepted only while the Compliance API is enabled. Mei-Ling picks her Admin API key with `read:plugins`. The Plugins API is for Claude Enterprise organizations only; Claude Platform (Claude Console) organizations and organizations with HIPAA readiness enabled do not have it.